A print shop's Claude agent queues jobs for a large-format printer, and the shop's server works through the requests as it gets to them. Sometimes a request sits for several minutes, and the developer wants to avoid printing a poster that the agent is no longer waiting for.

In Claude Managed Agents the print function is a custom tool: the session emits `agent.custom_tool_use`, and the shop's application runs it. A client should skip any call that closed before it ran the tool. Two signs in the session's events show that a call is closed:

- The call already has a result that this client didn't send.
- The call's thread has terminated.

Just before starting a job, the server checks for both and drops the job if either appears. The same check applies when the client reconnects to a paused session.